# YieldBook and Curve Tools Compared in `/review-fi-portfolio`

The `/review-fi-portfolio` command of the LSEG Financial Analytics Plugin, a partner-built plugin in Anthropic's anthropics/financial-services repository, draws on LSEG bond pricing, YieldBook analytics and yield curve tools. It sends Claude to the `fixed-income-portfolio` skill for background on portfolio analytics and scenario analysis. After the bonds are priced, four more tools are called, and they differ in how each call is scoped and what Claude does with the answer.

| Tool | How it is called | What Claude builds from it |
|---|---|---|
| `yieldbook_bond_reference` | For each bond | Composition breakdowns by sector, rating, maturity bucket and currency |
| `yieldbook_cashflow` | For each bond | A quarterly cashflow waterfall, with periods of concentrated maturities flagged |
| `yieldbook_scenario` | With seven rate shifts | The bonds that contribute most to upside and downside risk |
| `interest_rate_curve` | For the portfolio's primary currency | Each bond's spread to the curve and an assessment of the curve environment |

Two of these calls repeat bond by bond. The reference call describes what each holding is: Claude extracts its security type, sector, ratings, coupon type, call features, issuer and country. The cashflow call deals with timing, and its per-bond results are added together by quarter.

The scenario call is defined by a list of rate moves in basis points (bp, hundredths of a percentage point). That list is symmetric around no change: -200bp, -100bp, -50bp, 0bp, +50bp, +100bp and +200bp.

The curve call is scoped by currency. Claude requests the curve for the primary currency of the portfolio and then measures the spread of every bond against it.